When enabling a workload identity federation rule for a workspace through the Claude API, the rule goes in the URL and the workspace goes in the request body. A tagged workspace ID such as `wrkspc_01AbCdEfGhJkLmNpQrStUvWx` is passed as the string body parameter `workspace_id`, while the rule's ID is the string path parameter `federation_rule_id`. These are the inputs of Add Federation Rule Workspace, the beta endpoint `POST /v1/organizations/federation_rules/{federation_rule_id}/workspaces`.